The `API provider` line in Claude Code's `/status` output should contain `on Google Cloud` when Claude Code is set up for Claude Models on Google Cloud (Anthropic managed). If it doesn't, or if Claude Code asks you to log in, check three things. `CLAUDE_CODE_USE_ANTHROPIC_GOOGLE_CLOUD` must be `1`. The command `claude --version` must print 2.1.307 or later. `CLAUDE_CODE_USE_BEDROCK`, `CLAUDE_CODE_USE_FOUNDRY`, and `CLAUDE_CODE_USE_ANTHROPIC_AWS` must be removed from both your shell and your settings files. Restart Claude Code after changing any variable.